**I set up a few MCP servers for the Claude Desktop chat app. Will Claude Code in the Code tab see them too?**

Yes, in local sessions. The Code tab, which is Claude Code inside the Claude Desktop app, loads the MCP (Model Context Protocol) servers defined in `claude_desktop_config.json` together with those in `~/.claude.json` and `.mcp.json`.

Other environments differ in where those servers run. A WSL session loads the `claude_desktop_config.json` servers as well, unless the session lacks connectors, and they run on the Windows side. In an SSH session, most of them start on the remote machine instead of on your computer.